**Overnight catalog jobs come back errored**

An online furniture retailer enriches thousands of product records each night using Claude's batch processing. A developer copies the request template from the daytime chat assistant, which uses async tools to query slow supplier systems. The next morning, the copied requests show an `errored` result.

Batch processing isn't available with async tools. Inside a batch, a request that includes the wait tool or `status` ends as `errored`. The daytime template declares the wait tool, which Claude uses to wait for a call that is still running, and that alone is enough to cause the failure.

To stay in a batch, the nightly requests must contain neither the wait tool nor `status`. If the enrichment really depends on async supplier calls, the developer should move that work out of the batch and send requests to the Messages API directly.